Wanjiru Chowdhury volunteers as webmaster for a community garden and opens Claude Code only now and then. She installed a search toolkit months ago and can never remember its command names.

With the SearchFit SEO plugin she doesn't need them. Besides slash commands such as `/seo-check`, the plugin can be used through natural-language requests. Its listing gives two examples:

```
audit example.com for SEO issues
create a content strategy for my blog
```

A request like these activates the relevant skills automatically, because the plugin's 11 skills are auto-activating. Among them are SEO audit and content strategy, the subjects of the two examples. Wanjiru can describe what she wants for the garden's site in a plain sentence.